**Q: We run the Claude apps gateway with proxy-only egress. I assumed its built-in SSRF guard still filters destinations, so our proxy team has nothing to do. True?**

That's mistaken. Normally the gateway's server-side request forgery (SSRF) guard resolves DNS and blocks link-local and cloud-metadata addresses, plus loopback and `0.0.0.0` by default. With proxy-only egress, that address check moves to your forward proxy. The Claude apps gateway sends the proxy hostnames, and the proxy's allowlist must refuse the blocked destinations. The same shift happens when the gateway connects to your identity provider (IdP) by hostname: the check moves to the forward proxy for the IdP requests it carries, and the proxy must refuse the blocked destinations for those too.